**How big is the connection pool, and who owns it?**

*Quick one on the `anthropic` gem: is HTTP connection pooling global to the process? What's the default size?*

The pool belongs to the client instance. In the Anthropic Ruby SDK, every `Anthropic::Client` has its own HTTP connection pool, and the default size is 99. Two clients therefore mean two separate pools. For that reason, the recommendation in most settings is to create the client once for each application and reuse it for your Claude API calls:

```ruby
anthropic = Anthropic::Client.new # create once

message = anthropic.messages.create(
  max_tokens: 1024,
  messages: [{role: "user", content: "Hello, Claude"}],
  model: Anthropic::Model::CLAUDE_OPUS_5_6
)
```

Client instances are threadsafe, so threads can share that single client.